**When is logging to stdout safe in an MCP server?**

Whether log lines can go to standard output depends on how a Model Context Protocol server talks to its client. If its JSON-RPC messages travel over STDIO, text written to stdout corrupts them, so a Ruby server of that kind avoids `puts` and `print`. If the server answers with HTTP responses, stdout logging leaves those responses untouched. The kind of server that can log to stdout freely is the HTTP-based one.